**We need to point our Claude Tag Salesforce connector at a different host. I went looking for "Allowed websites" again and it seems to be gone. How do I change it?**

The setting is still there under another name: the **Edit connection** dialog labels it **Allowed hosts**. To get to it:

1. Go to **Organization settings > Claude Tag > Claude's connectors**.
2. Click **Salesforce**.
3. In the **Access from** table, open the menu on the credential's row.
4. Click **Edit**.
5. Change the host under **Allowed hosts** and click **Save**.

The value is your Salesforce org's host, for example `yourcompany.my.salesforce.com`. **Allowed websites** is the label in the connect form used when first adding the connector.